**Holding a self-hosted agent still while you investigate**

When an agent in self-hosted Claude Managed Agents behaves unexpectedly and you want time to look into it, one request can cut into its active sessions and turn away further work until you lift the hold. Do not assume everything has stopped, since certain work may keep going. The operation is pausing the agent, added on December 9, 2026, and unpausing reverses it.